Before February 27, 2025, giving Claude's Messages API a PDF or an image meant converting it to base64. That encoding step ceased to be necessary when Anthropic allowed both kinds of file to be referenced by a URL instead. The Messages API feature that carries such a direct reference is the URL source block.